Yesterday Ingrid, an admin at a wind-turbine maintenance company, connected an AWS role so that Claude could call AWS APIs from Slack, and she created a new bundle in the dialog. Today no channel seems able to use it.

Nothing is broken. With federated agent access in Claude Tag, where Claude proves its identity with a short-lived signed token, a connection applies wherever its bundle applies, and a bundle created in the connect dialog applies nowhere until an admin chooses places. To fix it at `claude.ai/admin-settings/claude-tag`, she does the following:

1. Find the bundle on the **Bundles** tab.
2. Add places under **Where it applies**.
3. Click **Save changes**.

She can also choose places from the connector's page instead. To confirm, she asks Claude in one of those channels to make a small request, then checks its reply and her system's logs.